Safety Case endpoints in the Compliance API accept two kinds of key: some Compliance Access Keys and Console Admin API keys. The word "some" matters, since holding a key of one of these types does not by itself establish access. Reading a flagged message follows a separate rule and is done with an access token instead of a key.